Turning on **Auto-review for Claude Science sessions** at the organization level isn't the whole setup for an Enterprise organization with custom roles. Each role that needs Claude's automatic checks of code-based analyses also has to be given the feature, through the **Auto-review** setting found under **Claude Science in Claude**. Custom roles are at claude.ai/admin-settings/roles. Some Enterprise organizations don't have auto-review available yet.